# Design Note: Attention Alerts for Claude Code on Windows

**Goal.** Developers who run Claude Code on Windows, some of them inside WSL, want to work on other tasks and be told when Claude needs them.

**Options considered.** Claude Code offers several extension mechanisms. Skills supply Claude with added instructions and executable commands. Subagents carry out tasks in isolated contexts. Plugins bundle extensions for sharing across projects. Prompt-based and agent-based hooks ask a Claude model to evaluate a condition, which suits decisions that need judgment. An alert involves no judgment and has to happen reliably, so it should not depend on the LLM electing to send it.

**Decision.** Use a command hook: a user-defined shell command that Claude Code itself runs at a set point in its lifecycle. The event is `Notification`, which Claude Code fires when Claude is waiting for input or permission. Each developer adds this to `~/.claude/settings.json`:

```json
{
  "hooks": {
    "Notification": [
      {
        "matcher": "",
        "hooks": [
          {
            "type": "command",
            "command": "powershell.exe -Command \"[System.Reflection.Assembly]::LoadWithPartialName('System.Windows.Forms'); [System.Windows.Forms.MessageBox]::Show('Claude Code needs your attention', 'Claude Code')\""
          }
        ]
      }
    ]
  }
}
```

**Scope.** Leaving `matcher` as an empty string covers all notification types. A developer who wants fewer alerts can set it to a specific notification type, which limits the hook to that event.

**Known limitations.**

- The command opens a dialog box and not a corner notification, and the dialog can open behind the terminal window. Developers should run the command directly in PowerShell first to see how it behaves.
- Under WSL, the hook requires `powershell.exe` to be available on the `PATH` through Windows interop.